**Q: I'm new to Claude Code. `/code-review` lists an `ultra` option, but it tells me something about needing an account. Is my install broken?**

Nothing is broken. The `ultra` option of `/code-review` is the cloud review, and the cloud review requires a claude.ai account. Claude Code 2.1.172 (June 10, 2026) changed the command so that `ultra` stays visible even when you aren't signed in to claude.ai, together with an explanation of that account requirement. Seeing the option in the list therefore doesn't mean that you can run it yet. If you want the `ultra` review, you need a claude.ai account and need to be signed in to it.